Two weeks after turning on **Enable for your team**, Hiro hears that Claude can use the browser on newer laptops but not on the older ones in the design studio. He also remembers switching off a connector setting some time ago.

That setting is worth checking first. In Claude Desktop on third-party (3P), versions before 20.24353.0 don't connect to Claude in Chrome, Anthropic's browser extension, while the **Allow local MCP servers** switch is off.

Hiro opens the **Connectors** page under **Desktop 3P** and turns **Allow local MCP servers** on. It has to stay on for as long as any device runs a version earlier than 20.24353.0. The newer laptops were unaffected because, in Claude Desktop 20.24353.0 or later, that switch has no effect on Claude in Chrome.